**Worked Example: A Scenario Brief with Claude Cowork**

An operations lead at a retail chain wants a planning brief and decides to hand it to Claude Cowork.

**Setup.** She opens Claude in the desktop app and chooses the folder on her computer that holds the planning files. Had she been outside the desktop app, she would have chosen a project as the home for the task's context. She also turns on the connectors that hold relevant material, then writes her prompt.

**The nuance.** Along with describing the brief and its inputs, she adds one sentence drawn from her own knowledge of the business: she wants base, best and worst case scenarios that also account for the 3 new locations opened in Q3 last year. Claude might not have seen the importance of those openings on its own, which is why details from the user's expertise belong in a Cowork prompt.

**The review.** When the brief arrives, she reads it as a draft from someone trusted but not yet fully known, and she asks three questions. Does it meet the objective she set, or something slightly different? Are the facts accurate? Does anything sound made up?

The brief does contain all three scenarios, so the first check passes. For accuracy, she asks Claude to identify the documents it pulled from, then opens them and confirms the figures herself. On the third check she finds a quote attributed to a store manager that appears in none of the inputs. A date, name or quote that cannot be traced to an input is a warning flag, so she marks it as unverified before the brief goes anywhere.